A developer building a trip-planning assistant changes the request as a chat unfolds: a booking tool appears once dates are fixed, the instructions tighten, and hard itineraries get more reasoning. Each edit makes the Claude API reprocess conversation history it had already cached.

Prompt caching matches on the exact prefix of the rendered prompt, ordered `tools`, `system`, `messages`. Editing tool definitions or the system prompt at the top level alters that prefix, and a top-level `effort` change always invalidates the messages cache. All three changes have a cache-preserving form: put the change in a system message inside `messages[]`, after the cached prefix.

Check each form separately, since model lists differ. Tool changes need `mid-conversation-tool-changes-2026-07-01` or `inline-tools-2026-09-15`. Effort changes need `mid-conversation-output-config-2026-07-01`. Plain system messages need no beta header. Claude Opus 4.8, for example, supports tool and instruction changes but is absent from the effort list.